A rubric written for the wrong job cannot guide an agent in Claude Managed Agents (beta). Take an outcome, a task that a grader scores against listed criteria, whose two fields disagree:

```json
{
  "type": "user.define_outcome",
  "description": "Build a DCF model for Costco in .xlsx",
  "rubric": {"type": "text", "content": "- The deliverable is a CSV file, not an .xlsx file"}
}
```

A contradiction between `description` and `rubric` is an example of a fundamental mismatch between rubric and task. For such a mismatch the session goes `idle`, and the `result` reported on `span.outcome_evaluation_end` is `failed`.